Leila, a workspace administrator at a publisher, keeps a hand-made spreadsheet noting which of the company's Claude project labels may also be used on individual conversations. It keeps drifting out of date, and she wants to read the answer from the system.

List Project Tag Keys (`GET /v1/organizations/apps/project_tag_keys`) in the Claude Admin API supplies it. Each returned `BetaProjectTagKey` object has the boolean `allow_on_chats_and_sessions`, which says whether the tag key is also allowed on chats and sessions.

One rule affects how she reads it: the field is always `false` while the key is archived. If she requests archived keys with `include_archived=true`, every one of them shows `false`, so she should check `archived_at` too, which is `null` only for active keys. The Admin API for project tags is in beta for eligible Claude Enterprise organizations and requires `anthropic-beta: ce-project-tags-2026-10-09`.